Solutions architect Ingrid works inside a Google Cloud project and signs in with `gcloud`. Her platform has Anthropic's approval to read its lists of qualifying organizations, and she wants to make the request with her Google credentials.

On Google Cloud (Anthropic managed), the beta Get Eligibility List endpoint is reached through `claude.googleapis.com`. It reads one version of an eligibility list, the organizations that Anthropic has determined meet the definition in one of its policies:

```bash
curl https://claude.googleapis.com/v1/projects/$ANTHROPIC_GOOGLE_CLOUD_PROJECT/locations/global/claudeOrganization/invoke/v1/user_profiles/eligibility_lists/$ELIGIBILITY_LIST_ID \
    -H 'anthropic-version: 2026-10-21' \
    -H 'anthropic-beta: platform-efs-attestation-2026-11-05' \
    -H "Authorization: Bearer $(gcloud auth application-default print-access-token)"
```

The URL carries her project, the `global` location and, at the end, the version's `elst_...` ID. The bearer token is the output of `gcloud auth application-default print-access-token`. Ingrid sets `ANTHROPIC_GOOGLE_CLOUD_PROJECT` and `ELIGIBILITY_LIST_ID` before running the command. Only approved platforms can call this endpoint.